Enterprise Frontier Safeguards (beta) is one of two things that let a Claude Platform workspace accept a customer-managed encryption key (CMEK). The other is the Standard data retention setting, which is 30 days. A workspace needs to meet at least one of these conditions, and a workspace that meets neither can't have a key attached. This eligibility rule is the way CMEK interacts with zero data retention (ZDR).